**Short conversations never end up compacted in my saved file. Why?**

*Python script, Claude API. The log shows the background summary starting near the end, but the stored history is full length.*

Your loop is exiting before the request finishes, and the summary is lost. With background compaction (beta `compact-2026-09-04`), add a final step after the loop, before saving or continuing the conversation:

```python
if pending is not None:
    swap_in(history, pending.result(), sent)
executor.shutdown()
```

`pending` is the compaction future, and here you wait for its result. `swap_in` is your function that replaces the first `sent` messages with the summary when `stop_reason` is `"compaction"`. The `ThreadPoolExecutor` is shut down last.